**Q: Suppose I drop webhooks and use push or poll with a GitHub MCP server. What changes in the flow, and does the GitHub side need reworking?**

The GitHub side stays as it is. In the GitHub example of SEP-3415 (MCP Events extension, created 2026-10-05), the upstream leg from GitHub to the MCP server is identical in all three delivery modes.

With push, the client calls `events/stream` in place of `events/subscribe`. The forward proxy and the keepalive refresh both disappear, and the event travels from the server to the client SDK as a single `notifications/events/event`.

With poll, the subscribe call and the forward proxy are dropped. The SDK loops `events/poll` with the subscription inline, and the event comes back in the poll response.